**Writing the prompt when your app must receive a file (code execution tool, Python SDK)**

An inventory service asks `claude-opus-5-6` to build a PDF report and then downloads it. The code execution tool's built-in description already tells Claude to share files by copying them into `$OUTPUT_DIR`, the directory whose top-level files are returned as `file_id` entries. Claude does not receive that returned `content` list, though. To confirm capture, the prompt asks for the copy and a directory listing in the same command:

```python
import anthropic

client = anthropic.Anthropic()
tools = [{"type": "code_execution_20250825", "name": "code_execution"}]

prompt = (
    "Write /tmp/make_report.py so it creates /tmp/report.pdf, then run as one command: "
    'python /tmp/make_report.py && cp /tmp/report.pdf "$OUTPUT_DIR/" && ls "$OUTPUT_DIR"'
)
first = client.messages.create(
    model="claude-opus-5-6",
    max_tokens=4096,
    messages=[{"role": "user", "content": prompt}],
    tools=tools,
)
```

Leave the tool entry's `name` as `code_execution`, because that value is mandatory. The `type` string selects the tool version.

Should the report end up only in `/tmp`, it isn't returned, but it hasn't been lost either. When Claude runs code, the response has a top-level `container` object with an `id` and an `expires_at` timestamp. Send that `id` as the top-level `container` parameter and request the copy:

```python
retry = client.messages.create(
    model="claude-opus-5-6",
    max_tokens=4096,
    container=first.container.id,
    messages=[{"role": "user", "content":
        'Run: cp /tmp/report.pdf "$OUTPUT_DIR/" && ls "$OUTPUT_DIR"'}],
    tools=tools,
)
```

Without `container`, the retry would run in a new container that has no report in it. An expired container returns an error instead of being restored.